**What a Claude API file deletion request can carry in its headers**

A request that deletes a file through the Claude API can carry a version string, a list of beta values and a workspace ID. None of the three is marked as required for the Delete File endpoint, `DELETE /v1/files/{file_id}`, in the beta API reference. The version string goes in `anthropic-version`. The array of AnthropicBeta values belongs in `anthropic-beta`, the only array among them. The workspace ID, another string, is sent as `anthropic-workspace-id`.